SEP-994 (created 2025-07-17) is a Process-type SEP that establishes new processes for the Model Context Protocol (MCP) community. On backward compatibility, it does not affect existing protocol functionality. The communication guidelines that serve as its reference implementation are published at https://modelcontextprotocol.io/community/communication.